**I'm writing the release gate for Agent Skill updates. Is rerunning just the tests that touch the changed instructions sufficient before going to production?**

A partial run isn't sufficient. Before a new version of an Agent Skill is promoted to production, run the full evaluation suite, which is the set of representative queries covering cases where the Skill should trigger, cases where it shouldn't, and ambiguous edge cases.

The gate needs a second condition as well: treat every update as a new deployment that requires a full security review. Approval of an earlier version doesn't carry over to the new one. Pinning production to a specific version holds the update back until both the evaluations and the review are complete.